**The resume call: `client.messages.stream()` with two user messages (Python)**

A second `client.messages.stream()` call resumes an interrupted Messages API reply in the Anthropic Python SDK. Its first user message repeats the original `question`. Its second contains `saved`, the text kept from the broken stream, and asks Claude to continue. The loop gathers the continuation in `rest`. This method handles text only and requires Claude 4.6 or a later model; the example uses Claude Opus 5.5.

```python
with client.messages.stream(
    model="claude-opus-5-5",
    max_tokens=1024,
    messages=[
        {"role": "user", "content": question},
        {
            "role": "user",
            "content": (
                "Your previous response "
                "was interrupted and ended with "
                f"{saved} Continue from where "
                "you left off."
            ),
        },
    ],
) as stream:
    rest = ""
    for text in stream.text_stream:
        rest += text
```